**Worked example: describing the raw JSON of a Claude API response in Java**

A developer using the Anthropic Java SDK wants a small debugging routine. It should report how the documented `id` property arrived, and whether an undocumented property named `secretProperty` holds a boolean. The variables `client` and `params` are an existing `AnthropicClient` and `MessageCreateParams`.

```java
import com.anthropic.core.JsonField;
import com.anthropic.core.JsonValue;
import com.anthropic.models.messages.Message;
import java.util.Optional;

Message message = client.messages().create(params);

JsonField<String> id = message._id();
boolean absent = id.isMissing();
boolean explicitNull = id.isNull();
Optional<String> idText = id.asString();

JsonValue secret = message._additionalProperties().get("secretProperty");
String report = secret.accept(new JsonValue.Visitor<>() {
    @Override
    public String visitBoolean(boolean value) {
        return "It's a boolean!";
    }

    @Override
    public String visitNull() {
        return "It's null!";
    }
});
```

The first half uses `_id()`. Prefixing a property's method with `_` gives its raw JSON as a `JsonField`. `absent` is true when the response JSON has no `id` at all, whereas `explicitNull` is true when `id` was sent as literal null. `idText` shows whether the value was supplied as a string, and `asNumber()` and `asBoolean()` test for the other two primitive types.

The second half pulls an entry from the `Map<String, JsonValue>` that `_additionalProperties()` returns for undocumented properties. Passing a visitor to `accept()` selects the method that matches the value's type.

One gap remains in the routine. A number, string, array or object would reach `visitNumber`, `visitString`, `visitArray` or `visitObject`, none of which is implemented, and `visitMissing` is unimplemented too. All of them fall through to `visitDefault`, whose default behavior is to throw. Overriding `visitDefault` replaces that behavior for every unimplemented case.